A public library's chat helper stores past turns in mixed shapes. Some have `content` as a plain string, some as a list of parts, and a few assistant turns record that the earlier model declined to answer. The developer is about to write a normalizer before sending these turns to Claude with the OpenAI SDK.

Little normalizing is needed for Anthropic's OpenAI SDK compatibility layer, which accepts OpenAI-format messages on the Claude API. For the `user`, `assistant` and `tool` roles, `content` is fully supported both as a string and as an array of parts with `type == "text"`. For the `function` role, the supported form is a string. The declined turns are the exception to watch. On `assistant` messages, content parts of type `refusal` are ignored, and so are the `refusal` and `audio` fields, so text held only in those places has no effect on the request.